A property manager hiring a maintenance tech reads "Fixed AC units at stores" on one resume and "Managed HVAC asset lifecycle across a retail portfolio" on another. A third applicant worked commercial jobs but never mentions rooftops, which her post requires.

The hiring-screener skill in Anthropic's small-business plugin gives Claude two instructions here. The first is to read past presentation: its fair-screening reference uses those two lines to show that plain and polished wording may describe the same work, and the work is what gets scored.

The second covers silence. When a resume does not address a criterion, Claude marks it with a dash and does not infer. The reference flags "Probably has rooftop experience since they worked commercial" as the kind of guess that lets bias in through the back door, in both directions. The third applicant gets a dash for rooftop experience.